**I have to show stakeholders both the customer side and the back-office side. Do some Claude for commerce examples cover only shoppers?**

All four cover both sides. Claude for commerce, the open-source blueprint for a shopping agent and a merchant agent on Claude, has runnable examples for four verticals: retail, travel, telecom, and entertainment. Every one of them includes a customer storefront and a merchant portal, so whichever industry is closest to yours gives you the shopper's view and the store operator's view. Tell your audience that the data is fictional. What appears on screen comes with the example and doesn't reflect your catalog or any real store.